A PowerPoint file from Claude Desktop on third-party (3P) is possible only for a deck, because designs have no PowerPoint format. Both kinds of artifact can become PDF or HTML. PNG output is available for designs, and for a slide from version 6.28899.2 onward. Google Slides isn't a destination for designs or decks. To get a design's pages together with its files and uploads, users open the design, click **Export**, and choose **Entire project (.zip)**.